**Q: How long does Anthropic keep what happens inside the sandbox when Claude runs a script against my tools?**

Up to 30 days. The feature you're describing is programmatic tool calling, in which Claude writes code that calls your tools from a code execution container instead of making a model round trip per call. It is built on the code execution infrastructure and uses the same sandbox containers, so container data, including execution artifacts and outputs, falls under that 30-day retention window. Programmatic tool calling is not eligible for zero data retention (ZDR), and it is not HIPAA eligible either.